Inviting a freelancer, ending a contract and boosting a profile each have a tool named for them when Claude works with Upwork: `upwork__invite_freelancer`, `upwork__end_contract` and `upwork__boost_profile`. Two confirmation steps are named as well, `upwork__confirm_draft` for a draft and `upwork__confirm_attachment_upload` for an attachment upload. These action tools come with the Upwork plugin in the Claude marketplace.